**Q: Need the JSON for a Claude Code hook that inspects `rm` commands before they run. macOS.**

This configuration works for macOS and Linux:

```json
{
  "hooks": {
    "PreToolUse": [
      {
        "matcher": "Bash",
        "hooks": [
          {
            "type": "command",
            "if": "Bash(rm *)",
            "command": "${CLAUDE_PROJECT_DIR}/.claude/hooks/block-rm.sh",
            "args": []
          }
        ]
      }
    ]
  }
}
```

`PreToolUse` is the event that fires before a tool call executes. The `"Bash"` matcher restricts the group to Bash tool calls and Monitor commands, and the `if` rule restricts the handler to subcommands matching `rm *`. The decision itself comes from your script at `.claude/hooks/block-rm.sh` in the project, which must be executable: run `chmod +x .claude/hooks/block-rm.sh` from the project directory.